**I always heard that model choice is the big cost dial on the Claude API. Why would I look at effort before that?**

Effort lets you spend less while keeping the model you already have. The `output_config.effort` parameter scales how deeply the model thinks and how deep its tool calling goes, with the model itself unchanged. That is why the recommended order is to sweep effort first, testing the levels on your eval, and to touch the model only afterwards. Two caveats apply. Lower effort is a tradeoff that exchanges capability for cost, so it has to be measured. And not every model exposes an effort parameter: confirm that yours does before planning around it.